A departing teammate left Farah a shell script with five curl commands against one Claude Platform resource. They start an item, look it up, list all of them, call one off and file one away. Farah, a platform engineer at a game studio, wants typed Python in their place.

The resource is dreams, and the Anthropic Python SDK offers it in beta as `client.beta.dreams`. Four methods return a `BetaDream`: `create(**params)` (POST /v1/dreams), `retrieve(dream_id)` (GET /v1/dreams/{dream_id}), `cancel(dream_id)` (POST /v1/dreams/{dream_id}/cancel) and `archive(dream_id)` (POST /v1/dreams/{dream_id}/archive). The fifth, `list(**params)`, calls GET /v1/dreams and returns a `SyncPageCursor[BetaDream]`.

```python
# client: Anthropic Python SDK client
dream = client.beta.dreams.create(**create_params)
dream = client.beta.dreams.retrieve(dream_id)
dream = client.beta.dreams.cancel(dream_id)
dream = client.beta.dreams.archive(dream_id)
page = client.beta.dreams.list(**list_params)
```

Cancelling and archiving are separate calls, and both use POST.